**Two lists of IP addresses that an MCP tunnel depends on**

A Claude Enterprise MCP tunnel can involve two address lists that are easy to confuse. One holds Anthropic's addresses and belongs in your firewall. The other holds your addresses, and Anthropic checks it.

| | IP-based firewall rule | Claude IP allowlist |
| --- | --- | --- |
| Applies when | Your network filters traffic by IP address | Your organization has a Claude IP allowlist |
| Contains | The ranges marked inbound on Anthropic's IP addresses page | The egress address of each cluster, host, or forward proxy |
| Covers | Outbound TCP 443 for the tunnel stack's connections to Anthropic | Connect tokens and setup tokens |

The firewall column has a naming trap. The rule you write is an outbound rule, yet the ranges to copy are the ones listed as inbound.

The allowlist column has a permission requirement: the entries are added by someone with the Owner or Primary Owner role.

Anthropic compares the address with the allowlist at two moments, and a missing entry looks different at each. When the setup component (`setup`) runs, it fails with 403. When the tunnel client (`tunnel-client`) connects, its log shows `HTTP 403 Forbidden`.

Timing matters for a tunnel client that is already connected. An allowlist edit does not reach it until it next connects, and that connection occurs within 24 hours. A tunnel that keeps working right after an edit has therefore not yet shown that the edit was correct, and the effect can appear up to a day later.